**Q: My plan for a customer we marked under Anthropic's ZDR terms alone: remove the mark today, re-mark for EFS, and tell our account team afterward. Any problem?**

Yes, the order is backward. Two things come before you touch the mark that records the customer as eligible. First, finish setting up your organization for Enterprise Frontier Safeguards (EFS), and that setup includes the EFS terms. Second, have your Anthropic account team confirm that you can mark this particular customer for EFS.

Asking isn't enough: wait until you have the answer. The steps that follow the confirmation, which include changing or pausing the customer's requests, removing the mark and marking them again, end the customer's zero data retention (ZDR). This sequence applies to platforms that offer EFS to their customers on Claude Platform.